**Q: During a long build step the stream went quiet for several minutes and then ended. No error. Did my Claude Managed Agents async tools session finish, or is my network flaky?**

It may be neither. The server can end a session's event stream with no error after several minutes without an event, and one long tool call is a typical case. Streams can also simply drop. In a session created with async tools, the end of the stream is therefore no evidence that the turn is over.

Reconnect, and keep reconnecting until the turn has ended. After each reconnect, read the session's event history to pick up whatever you missed. To tell when to stop, go by idle events: keep reading at an idle with `requires_action`, and stop at any other idle.